**Q: For big documents I always pick the top effort level on Claude Fable 5.1, since more effort must mean better results. Is that the right default?**

No, start lower. The recommended starting point on Claude Fable 5.1 is `high` effort, and running long-deliverable requests there is the simplest approach. Step up to `xhigh` or `max` only for tasks where you have measured an improvement in quality. At those two levels the model can think longer, and it might draft much of a long document in its thinking before writing it again as the reply, which adds delay and output tokens. Compare results at `high` with a higher level on your own tasks before switching.